To get secure, reusable tools that compound across AI coding sessions and across teams, rather than tools that sprawl into unmaintainable one-offs, Datadog built a constrained framework. The claim that the framework produces tools of that kind is made in the description of Datadog's session at Code with Claude. Datadog's name for this framework is Temper.